**Copied commands that point at the wrong name**

A publishing house installed its Claude Enterprise MCP tunnel under the install name `editorial-tunnel`, to connect Claude to a manuscript database. A new engineer copies a standard rollout command, which refers to `mcp-tunnel`, and cannot find the deployment.

The standard steps for applying a change assume defaults unless a step says otherwise. Helm commands use the file `values.yaml` and the name `mcp-tunnel`. Docker Compose commands run in the install's deployment directory.

An install with another install name uses that name in place of `mcp-tunnel` in each step and command, including those of related procedures. The default form of the rollout check is:

```bash
kubectl -n mcp-tunnel rollout status deployment/mcp-tunnel
```

For the publisher's install, the same check becomes:

```bash
kubectl -n editorial-tunnel rollout status deployment/editorial-tunnel
```